A museum's technology coordinator is writing requirements for a desktop app that volunteers will use to enter virtual tours on Zoom. She has preferences for how sound, camera and sharing should be set by default, and she needs to tell the contractor when the app should apply them.

The partner-built Zoom plugin in Anthropic's knowledge-work-plugins GitHub repository gives the timing in its Join Meeting Pattern for the Electron Meeting SDK. Its operational check reads: "Apply settings defaults (audio/video/share) before join when supported." The defaults cover three areas, audio, video and share, and they go in ahead of joining the meeting. The instruction carries a condition, since it applies only when setting them before join is supported. Her requirement can state that the contractor applies these defaults before the join call wherever that support exists.